**Deciding whether Flai Google fits a reporting task**

A marketer who finds Flai Google in the Claude marketplace can check it against a task by asking a few questions in order.

**Is the data in Google Analytics or Google Ads?** Those are the two products that the plugin is built to analyze. Its google-reporting item covers both of them.

**Is the goal to compare campaigns or to understand a trend?** According to the plugin's listing, google-reporting compares campaign performance and explains trends, in addition to analyzing the two products. Someone who wants to see how one Google Ads campaign performed against another has a task that matches this description.

**Does the task involve reading data or changing it?** The google-reporting item does its work "using the connected read-only tools". The listed activities are analyzing, comparing and explaining, and the tools that support them are described as read-only.

**Who is the developer?** FlaiData makes the plugin, and the marketplace gives it the developer tier called Verified. The marketplace explains the term this way: "Verified plugins come from developers whose identity Anthropic has verified." The statement concerns the developer's identity.

**What does it cost?** Flai Google is listed as free, and it is also open source.